**Why can't I stack two `tool_result` blocks with the same `tool_use_id` in one user message?**

*I use async tools on the Claude Messages API, where a slow call gets `status: "running"` first and its outcome later. I left a Claude response out of `messages`, so the new result has to go into the message that I already sent.*

A message can contain only one result for each call, so what you do depends on what's already there:

- **Nothing for the call:** add the new result.
- **The first running result:** replace it with a final result alone, keeping the job ID. If the new result is still running, leave the block unchanged and hold the output.
- **A progress update (a later running result):** replace it with one block that has both outputs and the new `status`.